The route to meeting a 30-day retention rule on Claude Models on Google Cloud (Google managed) differs by model. With Claude Opus 5.6, you turn on data sharing, which lets Anthropic access that model's prompts and responses. With the other affected models, you complete the enablement steps on the model's page, reached from Google Cloud's "Anthropic's Claude on Google Cloud models" listing. If you need zero data retention, ask your account team whether you qualify for the exception. Google Cloud governs data handling on this offering, and the models under the retention rule are called Covered Models.